A contract PDF or an electronic health record (EHR) DocumentReference attachment arrives as a binary file, and its contents have to become text before they can be worked with as text. In Anthropic's experimental Claude for Healthcare plugin (repository anthropics/healthcare on GitHub), that conversion is the job of the skill named doc-extract. The formats it covers are PDF, DOCX, XLSX, PPTX and RTF, along with files already in plain text, markdown or HTML.